**Does the prompt need to say "use the PowerPoint Skill"?**

It does not. A user can describe the job in ordinary words, such as "Create a presentation about renewable energy with 5 slides". Sent to `claude-opus-5-6` through the Claude Messages API, with code execution enabled in `tools`, that sentence is enough for Claude to conclude that the PowerPoint Agent Skill applies. The developer's part is making the Skill available through this entry in `container.skills`:

```json
{"type": "anthropic", "skill_id": "pptx", "version": "latest"}
```

Connecting the task to the listed Skill is Claude's automatic Skill matching.